**`invite_audience` in `meeting_assistant_started`**

The `invite_audience` field belongs to the `meeting_assistant_started` activity, which the Claude API's Compliance endpoint `GET /v1/compliance/activities` returns for each start of the Claude Meetings assistant. It reports what the calendar invitation said about who was invited to the meeting. The field is required and takes one of five values: `verified_internal`, `has_external`, `unknown`, `not_checked` or `unspecified`.

```json
{
  "type": "meeting_assistant_started",
  "invite_audience": "verified_internal"
}
```